**Claude is waiting on a job that no longer exists**

A saved conversation is sent to the Claude API again, and Claude waits for a data import that was abandoned when the application stopped. The history explains the behavior: the import ran as an async tool call, and the last result recorded for it reads `running`. The API never demanded that the call be closed, so it was left open, and Claude can take the work to be still in progress. This risk belongs to any async call that an application drops without ending it or sending its real outcome.